Developers starting a new MCP (Model Context Protocol) implementation should register clients with Client ID Metadata Documents, which use a self-hosted HTTPS URL as the client identifier. Some authorization servers lack support for those documents, and for backwards compatibility with them an older option is still available. That option carries a deprecation notice dating from protocol version `2026-07-28` (PR #2858), and its name is Dynamic Client Registration.